Web browsing works from the server room of a community theater, where the firewall permits only a short list of outbound ports. The box-office agent's connector to Anthropic still can't establish its link from that network.

The theater is using MCP tunnels on Claude Platform, which are in research preview. In this stack, cloudflared makes an outbound connection to the tunnel edge, and a firewall that blocks outbound TCP/UDP on port 7844 to the edge is a common reason the tunnel won't connect.

The developer checks the cloudflared logs first, then asks for outbound port 7844 to the tunnel edge to be allowed for TCP and UDP. If the port turns out to be open already, the other common cause is a `TUNNEL_TOKEN` that is missing, expired, or copied incorrectly.